Swapping in a different organization's API key does not rescue sandbox code that unpauses or runs a deployment, sends a session event, adds a file to a session or rotates a repository's token. It may only change the error from 400 to either 400 or 403. The same holds for code that creates or updates an agent, session, environment or deployment, and for Messages API requests that redeem a fallback credit. All of these are restricted from `limited` cloud sandboxes in Claude Managed Agents (beta), in a staged rollout that begins December 14, 2026.